**Q: What should tau2-bench task 0 cost when I test my thinking/effort patch? I have no idea what normal looks like.**

The tau2-bench reference of the eval-audit-and-sweep skill, from Anthropic's "Picking the Right Model" workshop, gives two reference points. Task 0 ran at about $0.018 with haiku-4-5 and no knobs, meaning neither thinking nor effort was set. The same task ran at about $0.12 with opus-4-7 using adaptive thinking and high effort. The file says that anything in between with thinking/effort set means the environment variables (`TAU2_AGENT_THINKING` and `TAU2_AGENT_EFFORT` in the skill's patch) didn't reach the call. The cost appears in the terminal's `Agent Performance Metrics` panel.